Priya builds the front end for an online music school, and her teachers want a button panel to capture lessons held in the browser. She would rather start from working React code than wire everything by hand.

The partner-built Zoom plugin in the anthropics/knowledge-work-plugins repository has a starting point. Its video-sdk skill includes a cloud recording guide for the Zoom Video SDK for Web, and that guide contains an example TypeScript React component named `RecordingControls`. The component imports `VideoClient` and `RecordingStatus` from `@zoom/videosdk` and takes two props: `client`, the SDK client, and `isHost`, a boolean that says whether the current user is the host.

```typescript
import { VideoClient, RecordingStatus } from '@zoom/videosdk';

interface RecordingControlsProps {
  client: typeof VideoClient;
  isHost: boolean;
}
```

Priya passes in her client and sets `isHost` to true for the teacher hosting the lesson.